**Halfway through a tool round I realize Claude needs one more detail from me. A web search is still pending. Where does the detail go?**

Hold it until the turn is over. While a server tool such as web search is waiting, content placed after your `tool_result` blocks ends Claude's turn, and the Messages API rejects the request with a 400 `invalid_request_error`.

Send the results alone and keep continuing. As soon as a response's `stop_reason` is neither `tool_use` nor `pause_turn` (the value returned when a server-tool loop reaches its iteration limit), add the detail as a new user message in the same `messages` list. In Python:

```python
if response.stop_reason not in ("tool_use", "pause_turn"):
    messages.append({"role": "assistant", "content": response.content})
    messages.append({"role": "user", "content": "Use metric units."})
```